If a Claude API agent spends its wait in the gaps between model calls, slow tools may be the cause. First sort the tools: those with side effects or a required order need care, and near-instant ones are poor candidates. Read-only calls that don't depend on each other can run at the same time and can begin as each finishes streaming. Caching repeats and setting timeouts also help. For a custom tool whose run lasts minutes, the matching feature is async tools.